**Q: The setup commands all say `mcp-tunnel`, but our old beta tunnel install already has that name. What do I call the new one?**

Call it `mcp-tunnel-3`. When you replace a Claude Enterprise MCP tunnel marked "This is a beta tunnel", substitute `mcp-tunnel-3` for `mcp-tunnel` in every step and command that concerns the new install. The substitution is for the new install only; the old one keeps its own name.

Give the new install's files a directory of their own as well. Then, alongside the old install, follow either the Helm setup or the Docker Compose setup all the way through the test tool call. Keep the distinction in mind during later cleanup: a removal command that names `mcp-tunnel-3`, or runs in its directory, acts on the new install.